**Lab notebook: four experiments with message types in the Anthropic Python SDK v2**

Setup: `anthropic` 2.0.0 and pyright. `anthropic.types.MessageParam`, a single `TypedDict` in v1, is now a union of per-role types, and so is `anthropic.types.beta.BetaMessageParam`.

**Experiment 1: calling the name.**

```python
message = MessageParam(role="user", content="Summarize the log")
```

Result: a `TypeError` when the line runs, and the type checker flags it too. The name remains valid in annotations, so this works:

```python
message: MessageParam = {"role": "user", "content": "Summarize the log"}
```

**Experiment 2: subclassing.** `class Draft(MessageParam)` raises a `TypeError`, and `BetaMessageParam` behaves the same way. Subclass the type for one role:

```python
class Draft(UserMessageParam):
    id: str
```

**Experiment 3: a variable role.**

```python
def wrap(role: Literal["user", "assistant"], text: str) -> MessageParam:
    return {"role": role, "content": text}
```

Result: a type-checking failure only. A dict whose `role` can hold more than one role matches no member of the union. Branch on the role and return `{"role": "user", "content": text}` or `{"role": "assistant", "content": text}`.

**Experiment 4: beta messages.** For a `BetaMessageParam`, pyright reports `message["content"]`, because `content` is optional in `BetaSystemMessageParam`. Either read `message.get("content")` or confirm first that `message["role"]` is not `"system"`. The keys `clear_at` and `output_config` belong to `BetaSystemMessageParam` alone, so a beta user or assistant message can't have them. The TypeScript SDK v1 restricts those two fields, and makes beta system `content` optional, in the same way.

Summary of severity: experiments 1 and 2 stop the program, while 3 and 4 affect type checking only.